**My request returned 200, but the answer seems unaware of reasoning that was clearly in the replayed thinking blocks. Those blocks came from a different account. Could that be why?**

It could. On the Claude API, a `thinking` block produced by another account can be left out when that account is no longer in good standing. Nothing fails: the request succeeds and the model answers without that block's reasoning. This applies to requests to Claude Fable and Claude Mythos models, Claude Opus 5, Opus 5.5, Opus 5.6, Sonnet 5.5, Sonnet 5.6 and Haiku 5.5.

The cause is where the block came from. It is not an edit to the conversation history, so the remedies for edited history, such as keeping the history append-only, won't bring that reasoning back.